Walking between meetings, a purchasing lead wants to know which option came out ahead in a scored comparison. He worries that the Claude for Manufacturing plugin will hand him only a report page that he must open and read through to find the result.

The plugin's artifact style guide rules that out. An artifact, the HTML page a skill builds for a report or analysis, is "additive, never a replacement." The user still gets the short answer in chat, and the page is where they go for the full picture. Under that rule the purchasing lead reads the result in the chat reply, then opens the page when he wants the whole comparison behind it.